**Q: Our platform team has a requirement that would probably be an MCP extension, but it has nothing to do with login or permissions. If we raise it with the enterprise group, who actually receives it?**

The Extensions Working Group (WG) does. When requirements concern extensions other than authorization, the Model Context Protocol (MCP) Enterprise Interest Group bundles them and passes them to the Extensions WG as input. Authorization is the exception and takes a different route: enterprise auth requirements are gathered for the Authorization Interest Group. Since your requirement isn't about authorization, it falls on the Extensions WG side.